**`claude_code` as a product filter for per-user cost**

`claude_code` is the `products[]` value that restricts the beta Usage and Cost Analytics API to Claude Code. Combined with grouping by actor, the identity that made each request, it yields per-user Claude Code cost from the cost endpoint, `GET /v1/organizations/analytics/cost`:

```
products[]=claude_code&group_by[]=actor
```

Claude Console organizations have a second option in the Claude Code Analytics API. That API reports per-user Claude Code activity along with estimated cost.